**Q: I'm a new PI and have never set up anything like this. What does applying for the Claude Team plan for scientists involve, and how long until my students can use it?**

The application for Anthropic's Claude Team plan for scientists asks for two things: you confirm your institutional affiliation, and you briefly describe your research. Anthropic says that most applications are reviewed within 5-7 business days, so that window is typical rather than promised for every case. When your application is approved, you receive an email, and you can add seats right away. At that point you can bring your students and other members of your research team onto the plan.